**User event callbacks in the Zoom Video SDK Windows delegate**

`onUserJoin` and `onUserLeave` are two of five user event callbacks on `IZoomVideoSDKDelegate` in the Zoom Video SDK for Windows; each gets a user helper and a list of users. `onUserHostChanged` gets the helper and a single user. `onUserManagerChanged` and `onUserNameChanged` get no helper, only the `IZoomVideoSDKUser*`.

```cpp
void onUserJoin(IZoomVideoSDKUserHelper* helper,
                IVideoSDKVector<IZoomVideoSDKUser*>* userList) override {}
void onUserLeave(IZoomVideoSDKUserHelper* helper,
                 IVideoSDKVector<IZoomVideoSDKUser*>* userList) override {}
void onUserHostChanged(IZoomVideoSDKUserHelper* helper,
                       IZoomVideoSDKUser* user) override {}
void onUserManagerChanged(IZoomVideoSDKUser* user) override {}
void onUserNameChanged(IZoomVideoSDKUser* user) override {}
```